At an escape-room venue, a hint assistant carries the full puzzle guide in its instructions to Claude. Some teams fire off questions every minute, while others stay silent for twenty-five minutes. The developer wonders how long the stored guide lasts and whether a longer life requires a different kind of setting.

In Claude API prompt caching, the lifetime comes from the optional `ttl` (time-to-live) key inside the `cache_control` object. Leaving it out gives the default of 5 minutes. Adding the string `"1h"` extends that to one hour, and `type` remains `"ephemeral"` either way. These are the two versions of the `system` value for `client.messages.create` in the Python SDK:

```python
# 5 minutes (default)
system = [{"type": "text", "text": puzzle_guide,
           "cache_control": {"type": "ephemeral"}}]

# 1 hour
system = [{"type": "text", "text": puzzle_guide,
           "cache_control": {"type": "ephemeral", "ttl": "1h"}}]
```

The one-hour version covers the quiet teams' gaps.